**Adopting the Resumable Messages beta: what changes in my stream handler?**

*Today I treat every `content_block_stop` as "block done, append it to my content list."*

That assumption needs a check added. When a Claude Messages API request enables Resumable Messages, which are in beta, a `content_block_stop` event can have `incomplete: true`. The flag means that the block isn't part of the final Message `content`, so don't append it to your list. Two follow-up steps must also be skipped for such a block. Don't parse its tool input, and don't wait for its thinking signature. Put the test for `incomplete: true` at the top of your `content_block_stop` handler, ahead of any code that finalizes the block.